# Briefing: How a Return Visit Opens in the social-content-engine Example

**Subject.** The second run in the worked example for social-content-engine, a skill in Anthropic's small-business plugin (knowledge-work-plugins repository). The business is a fictional HVAC shop, Okonkwo Mechanical, whose owner, Ray Okonkwo, had earlier agreed to two posts a week on Facebook and Instagram.

**Timing.** Run 2 takes place three weeks after the calendar was first built.

**First move.** Claude begins by opening the content calendar already on file. It does not draft a new one from scratch.

**Status report.** Three items come first: what has gone out, what is still waiting, and when the calendar runs dry.

```
Since we last talked:
  Published:      6 posts (Jul 8 – Jul 25)
  Still queued:   2 posts (through Jul 29)
  Gap starting:   Jul 30
```

**Observation.** Claude points out which post drew the most comments. It was the Kirby Street before-and-after, which the calendar tags with the theme "Proof", and it led "by a distance."

**Proposal.** The run then puts a question to Ray: "Want me to extend from Jul 30 with more of the proof posts, same two a week?" The extension would start on the gap date, add more posts of the theme that drew the comments, and keep the existing cadence. Ray decides whether it goes ahead.

**The example's conclusion.** Of this pattern, in which the standing calendar is reopened, its status reported and an extension offered, the example says: "That is the difference between a campaign generator and a content operation."